**Is the /account-research skill in Claude Cowork fixed, or can my team have its own version?**

I manage a sales team and assumed plugin skills can't be changed. I want every rep's brief to look the same.

**Answer:** They can be changed. A plugin skill such as /account-research, from the Sales plugin, is a starting point. You can customize it with your own practices, or save the work from a task as a new skill:

```
Make what we've done in this task so far into a skill, or edit the /account-research skill with my feedback.
```

Once the customized skill carries your ICP (ideal customer profile), section order and opener style, share it with teammates. Every rep then researches accounts the same way, and managers see a consistent brief whoever built it.